A university lab goes quiet every summer. Its manager, Dr. Lindqvist, worries that Claude's saved notes, the weekly task she scheduled in Slack, and her channel's custom instructions will expire, so she has been copying them into a spreadsheet.

Time alone won't remove them. Claude Tag keeps routines that haven't ended (scheduled and run-once tasks), memory (Claude's saved notes), scopes (workspace and channel settings), and account links until an action in Slack or the Claude admin settings deletes them. Disconnecting the workspace is one such action.

Session transcripts, the records of each conversation's work, are kept the same way with one exception: a retention period can delete them. To check, an Owner on the Enterprise plan can look at **Retention period for Claude Tag sessions** under **Organization settings > Data and privacy**. Another period covering cloud sessions can also delete them.